**Looping over hundreds of profiles for approval status feels wasteful**

*Asked by a backend engineer:* Our end customers apply to Anthropic for zero data retention (ZDR) on Covered Models through enrollment links we send. One list call for user profiles ought to give me every approval at once, right?

*Answer:* It won't. On the Claude API, the call that lists user profiles doesn't return the approval status. A user profile is the record you create for each end customer, and you have to retrieve each one by its ID. With the Python SDK:

```python
client = anthropic.Anthropic()

profile = client.user_profiles.retrieve(profile_id)

print(profile.programs)
```

Read the data retention exemption status inside `programs`. Leave off any beta whose name starts with `user-profiles-`, since some of them omit the status.